Text typed into an exercise from academy.claude.com is not saved when the exercise is worked in an interactive card. Neither Claude nor the connector is sent that text by the card. This handling of exercise input is stated in the marketplace listing for the Claude Academy connector, which brings Anthropic's courses and tutorials into Claude.